**Q: My understanding is that the Grafana Cloud plugin for Claude only has tools for incidents, on-call, alerts, dashboards, and annotations. Is there really nothing else?**

There is more than that. The Grafana Cloud plugin's Claude marketplace listing names eight tools outside those groups. Two start with "find": `find_error_pattern_logs` and `find_slow_requests`. Another two start with "describe": `describe_infrastructure` and `describe_clickhouse_table`. A pair of "get" tools, `get_datasource` and `get_assertions`, also appears, and the remaining ones are `ask_assistant` and `generate_deeplink`. The listing presents the plugin as a direct connection between Claude and your Grafana Cloud stack, with uses that include querying metrics, logs, traces, and profiles.